Dolores manages the laptop fleet at a logistics firm. She has installed the company's private root certificate on every machine at the operating-system level, and she wants to know whether developers' terminal coding tool will pick it up or need a separate copy.

Claude Code reads the OS trust store by default on the native binary and on Node 22.15 or later. The `CLAUDE_CODE_CERT_STORE` variable controls this behavior. When developers run `/login` against the firm's Claude apps gateway, whose TLS chain is signed by that private certificate authority (CA), Dolores's task is to make sure that they are on one of those current runtimes. For a machine where the CA is not in the OS trust store, `NODE_EXTRA_CA_CERTS` is set to the CA certificate PEM before launch. The first-connect fingerprint prompt still applies.